`max_items` is one of three optional arguments accepted by `anthropic_beta_effective_spend_limits`, the data source in the public beta Anthropic Terraform provider that reports members' effective spend limits. It is a Number and sets the maximum number of items to fetch. When `max_items` is unset or 0, all items are fetched. The other two optional arguments are `period` and `user_ids`, each a List of String.

```hcl
data "anthropic_beta_effective_spend_limits" "sample" {
  max_items = 10
}
```